Consultant Beatriz keeps client projects deep in nested folders. When she printed her location under the Claude Code prompt, the long path pushed everything else aside, and only the last part matters to her.

In the Claude Code status line, the bar that displays a script's output after handing it JSON session data on stdin, the directory comes from the `workspace.current_dir` field. The multi-line example shows only the folder name by stripping the rest of the path, with a different tool in each language.

Bash, using `jq`:

```bash
input=$(cat)
DIR=$(echo "$input" | jq -r '.workspace.current_dir')
echo "📁 ${DIR##*/}"
```

Python, where `data` is the parsed JSON and `os` is imported:

```python
directory = os.path.basename(data['workspace']['current_dir'])
```

Node.js, after `const path = require('path');`:

```javascript
const dir = path.basename(data.workspace.current_dir);
```

A path such as `/home/beatriz/clients/acme/website` then appears as `website`.